Brief explanations matched with hands-on exercises let a learner experience the limits of generative AI directly. One Claude Academy course uses that format across six sections, in this order: Getting started (3 lessons), Next Token Prediction (2 lessons), Knowledge (2 lessons), Working Memory (2 lessons), Steerability (2 lessons), and Putting it all together and next steps (3 lessons). The course with this outline is "AI capabilities and limitations".